Routine work need not begin on the most expensive Claude model if an admin chooses the starting model for new conversations, a setting that reaches Claude Code, Cowork and chat. An admin can likewise decide which models particular roles, or the whole organization, have available. Anthropic's July 2, 2026 announcement for Claude Enterprise calls these controls model defaults and entitlements.